**Can tool arguments stream in as Claude writes them? I thought only a beta header controlled that.**

There is also a per-tool setting. A custom tool in the Claude Messages API accepts `eager_input_streaming`, an optional boolean or null, with three outcomes. With `true`, the tool's input parameters stream incrementally as they are generated, and types are inferred on the fly instead of the full JSON output being buffered. With `false`, streaming is turned off for that tool, even when the fine-grained-tool-streaming beta is active. With null, which is the default, behavior follows the beta headers on the request. The headers therefore set the baseline, and an explicit value lets you decide for an individual tool.